# Troubleshooting: axt-verify fails new events with exit status 1

**Applies to:** `axt-verify`, Anthropic's open-source Go verifier for the Access Transparency transparency log (beta) on Claude Platform.

**Symptom.** Scheduled runs begin to exit with status `1`. Newer events are reported as verification failures, while older leaves continue to verify.

**Cause to check.** A leaf is the log's entry for one event, and its leaf version fixes which fields it holds. A release can rebuild only the versions that existed when it shipped. All releases handle `0x01`, whereas `0x02` needs `v0.2.0` or later. Once your log writes a version your release lacks, every event with that version fails. Events without the version's optional fields (for `0x02`, `user_profile_id`) fail too.

**Diagnosis.** Print the release you run:

```bash
axt-verify version
```

**Fix.** Install the newest release with the command used originally, which needs Go 1.27 or newer:

```bash
go install github.com/anthropics/axt-verify/cmd/axt-verify@latest
```

Leave `--org`, the `--state` file and the schedule unchanged. Running a release that rebuilds the version on that same state file clears these failures, and the append-only check resumes at the point where your last run stopped.

**Similar failures after a downgrade.** An earlier release that is handed a state file saved by a newer one reports each event that was awaiting a checkpoint as a verification failure. The safe way back is a copy of the state file taken before the newer release first ran.

**Prevention.** Treat a new version as able to appear in your log at any moment after a release that rebuilds it is published, and install such a release right away. Upgrading early changes nothing for existing leaves, since newer releases still rebuild the earlier versions.